`serverCommand` and `serverName` entries are how managed MCP lists match servers that users add to Claude Desktop (v5.1231.0 or later checks them). In `allowedMcpServers`, permit such a server with a `serverCommand` entry; a `serverName` entry works only while the allowlist holds no `serverCommand` entries. In `deniedMcpServers`, both types block. Placement is a second requirement: the lists and `allowManagedMcpServersOnly` go in the highest-ranking managed settings source. Claude Desktop won't pick them up from a `policyHelper` or a gateway policy.